**I'm new to Zoom Scribe batch jobs. Once I send one off, how do I know it's done, and where do the transcripts come in?**

The scribe skill of the partner-built Zoom plugin for Claude (in anthropics/knowledge-work-plugins) lays the batch pipeline out in five steps:

```text
submit batch job
  -> receive job_id
  -> poll /jobs or wait for webhook
  -> inspect /jobs/{jobId}/files
  -> ingest transcript outputs
```

You submit the job and get a `job_id` back. For the waiting stage you have two options, which are polling `/jobs` or waiting for a webhook call. After that, you inspect `/jobs/{jobId}/files` for that job, and the last step is ingesting the transcript outputs.